**Q: Web search alone should cover a prompt such as "compare this quarter's earnings across the top five cloud providers," shouldn't it? It's just looking things up.**

Looking things up is half of it. That question needs both up-to-date information and nontrivial computation over it, which is the case for pairing web search with code execution on the Claude API. Claude searches for the data, then writes Python to process, tabulate or visualize it. If the first pass surfaces a gap, it may search again.

```json
{
  "tools": [
    { "type": "web_search_20260209", "name": "web_search" },
    { "type": "code_execution_20260521", "name": "code_execution" }
  ]
}
```

This combination is the research agent pattern: search finds sources, while code execution analyzes and synthesizes them.